**Q: Base URL and headers for the Claude Tag API?**

Every path of the Claude Tag API (beta, Claude Enterprise plans) starts with `https://api.anthropic.com/v1/organizations/claude_tag`. Send three headers on each request: `x-api-key` with your key, `anthropic-version: 2026-10-21`, and `anthropic-beta: experimental-claude-tag-2026-10-21`. A POST that carries a JSON body also sends `content-type: application/json`. This curl call reads the key from the `ANTHROPIC_API_KEY` environment variable and the channel's `id` from `CHANNEL_ID`:

```bash
curl -X POST \
  "https://api.anthropic.com/v1/organizations/claude_tag/slack_channels/$CHANNEL_ID" \
  -H "content-type: application/json" \
  -H "x-api-key: $ANTHROPIC_API_KEY" \
  -H "anthropic-version: 2026-10-21" \
  -H "anthropic-beta: experimental-claude-tag-2026-10-21" \
  -d '{"settings": {"enabled": false}}'
```